**Worked example: scoring one prospect in the lead-finder skill**

The lead-finder skill in Anthropic's Small Business plugin orders a business owner's prospect list with a weighted formula, and setting that working order is the list's main purpose. Each input runs from 0 to 10:

```
score = (fit x 0.4) + (signal x 0.4) + (reachability x 0.2)
```

Fit measures the match to the customer profile, signal measures evidence of current activity at the company, and reachability measures how directly the owner can reach the decision-maker.

Suppose a hypothetical company has a fit of 8 and has recently changed owners. A leadership or ownership change earns a signal of 8, because new decision-makers re-evaluate vendors. Two other triggers would earn the same 8: funding, an acquisition or a major contract won, which bring money and new needs together, and recent poor reviews of the current provider, which the skill's scoring guide calls usually the warmest signal available.

The decision-maker is named, but the contact is inferred and unverified, so reachability is 6. The score is 3.2 + 3.2 + 1.2 = 7.6.

Changing the route changes the last term. A verified direct contact (8) gives 8.0, and a shared customer or mutual connection who would introduce (10) gives 8.4. A named person who is not the decision-maker (4) gives 7.2, a general company contact (3) gives 7.0, and no contact route at all (1) gives 6.6.

Now suppose the customer profile has a counter-pattern, such as the guide's example "under 10 employees churns", and this company matches it. Its fit is then capped at 4 regardless of everything else. With signal 8 and reachability 6, the score falls to 1.6 + 3.2 + 1.2 = 6.0.